account-brief is one of the skills in the Endgame plugin for Claude. It produces a source-backed account brief for GTM (go-to-market) work. The skill's description says to use it when a user asks for an account overview, an account brief, account research, account prep or an account strategy snapshot. The plugin it belongs to works from the user's Endgame customer and prospect context.